**Worked example: the cost of chatting with a cached book**

Anthropic recommends prompt caching, which reuses context between API calls to Claude, for "talking to" books, papers, documentation, podcast transcripts and other long-form content. The developer embeds the entire document in the prompt and lets users ask questions. For large document processing generally, Anthropic says complete material, including images, can be included without increasing response latency.

Suppose a book runs to 100,000 tokens and the model is Claude 3.5 Sonnet, which had a 200K context window and which Anthropic then called its most intelligent model to date. The prompt caching announcement priced it, per million tokens (MTok), at $3 for input, $3.75 for a cache write, $0.30 for a cache read and $15 for output.

The book is 0.1 MTok, so its input cost works out as follows:

1. Sending it uncached costs 0.1 × $3 = $0.30 per request.
2. Writing it to the cache costs 0.1 × $3.75 = $0.375.
3. Reading it from the cache costs 0.1 × $0.30 = $0.03 per request.

These results reflect the rule Anthropic gave for Claude 3.5 Sonnet, Claude 3 Opus and Claude 3 Haiku in the beta: writes cost 25% more than base input, and reads cost 10% of it. Read pricing varies by model, so that ratio is not universal. The total depends on how many tokens are cached and how often they are used.

Anthropic's own figures for chatting with a book through a 100,000-token cached prompt showed cost down 90%, and time to first token, the wait before the response begins, down from 11.5s to 2.4s (-79%).